A departure date that is not in the future and a `calculate` call lacking its required `expression` property are the two bad-input cases among the Model Context Protocol (MCP) 2026-07-28 examples for `tools/call`. Neither changes `resultType`, which reads `"complete"` in both. Each carries an explanatory text block and comes back as a `CallToolResult` whose `isError` is true.

```json
{"resultType": "complete", "content": [{"type": "text", "text": "Invalid departure date: must be in the future. Current date is 08/08/2025."}], "isError": true}
```

```json
{"resultType": "complete", "content": [{"type": "text", "text": "Invalid arguments for tool calculate: Missing required property 'expression'"}], "isError": true}
```